# Decision guide: are you ready to regenerate an organization webhook signing secret?

The Claude API signs deliveries for an organization webhook endpoint with that endpoint's signing secret. Calling `POST /v1/organizations/webhooks/{webhook_endpoint_id}/regenerate_signing_secret` replaces the secret. Work through these questions before you send the request.

**Does your organization have HIPAA readiness enabled?** If so, stop here. Organization webhook endpoints, which are in beta, are not offered to organizations with HIPAA readiness enabled.

**Has Anthropic turned the feature on for your organization?** Anthropic enables organization webhook endpoints per organization. Until yours is enabled, the regenerate request returns `404`. A request that lacks `anthropic-beta: webhooks-2026-10-07` returns the same status, so send that header every time.

**Can you give up the current secret right now?** The old secret stops working immediately. If something still depends on it and cannot be updated promptly, choose a better moment for the call.

**Will the response be saved?** A 200 response returns a `BetaOrganizationWebhookEndpointSigningSecret` object with one string field, `signing_secret`, and later deliveries are signed with that value. You cannot fetch the value afterward, since no other response includes it.

**Does your script handle failures?** It should read `error.details.error_code` from the response body, where the code `sandbox_egress_restricted` can appear alongside HTTP status 403. It should also cope with the general HTTP errors that any Claude API method can return.

Go ahead with the call when the answer to the first question is no and the answers to the other four are yes.